The Google Docs, Sheets, and Slides connectors (in beta as of October 6, 2026) let a user begin in Claude and have it create and edit Google files from the chat. Anthropic says that starting from Claude in this way makes most sense in two situations: when the user needs a new file, and when the work spans several files.